**Question: I don't have an Anthropic key or any agents set up yet. Can I still test the server in the copilot-kit-ag-ui quickstart?**

Yes, most of it. The copilot-kit-ag-ui demo in Anthropic's claude-quickstarts repository boots with stub IDs, meaning placeholder values, and serves everything apart from a live agent turn. Its Claude Code skill `verify` uses these commands:

```sh
npm install && npm run build
ANTHROPIC_API_KEY=sk-ant-test ANTHROPIC_ENVIRONMENT_ID=env_x \
  ANTHROPIC_AGENT_ID=agent_x ANTHROPIC_AGENT_VERSION=1 PORT=8799 npm start
```

The API key, environment ID, agent ID and agent version are all dummies here, and the server listens on port 8799. You can probe its wiring from there, but a real reply from the agent needs real credentials and provisioned agents.